Levels 1 to 4 are the depths of the Zoom Windows Meeting SDK's tree of singleton objects, and the Zoom plugin's singleton hierarchy guide assigns each a time of use. Level 1 belongs to app startup, before joining a meeting. Level 2 is reached after joining, for meeting features. Level 3 serves specialized sub-features, and Level 4 serves batch or bulk operations. In the examples, BO stands for breakout rooms.

```cpp
CreateMeetingService()                        // Level 1
CreateAuthService()                           // Level 1
meetingService->GetMeetingAudioController()   // Level 2
boController->GetBOCreatorHelper()            // Level 3
boCreator->GetBatchCreateBOHelper()           // Level 4
```